`--google-cloud-workspace-id` and its environment counterpart `ANTHROPIC_GOOGLE_CLOUD_WORKSPACE_ID` set the workspace when the `ant` CLI calls Claude Models on Google Cloud (Anthropic managed). The similar-looking `--workspace-id` flag and `ANTHROPIC_WORKSPACE_ID` variable need to stay unset: the CLI still sends their value as an `anthropic-workspace-id` header, which requests to this offering must not carry.

```bash
unset ANTHROPIC_WORKSPACE_ID
export ANTHROPIC_GOOGLE_CLOUD_WORKSPACE_ID=my-workspace-id
```